In the math-proof plugin's siege skill, the missing statement (the single unproved claim that would finish the proof chain) is entered in the ledger as an OPEN line with locator `roundN_plan`, N being the current round's number. This happens when it is first stated and whenever its wording changes, and the OPEN line of the replaced wording is RETRACTED. The judge adds its own sketch, at most fifteen lines, of why the statement should hold. It also lists each query already spent on it, with locator, approach and what it yielded.